**Which Claude Tag endpoint do I call to list the Bundles on a given Slack channel? I can't find it.**

There isn't one. The Claude Tag API (beta, Claude Enterprise only) has no endpoint that returns the Bundles of a single channel, and none for a single workspace either.

Work from the other direction. A Bundle is a named set of access such as connectors and repositories, and its targets are its attachments to channels and workspaces. List each Bundle's targets, then keep the Bundles that point to your channel's `slch_` ID or to its workspace's `slws_` ID, because a workspace attachment covers that workspace's channels too. Targets show only channels and workspaces, so check claude.ai for other attachments.